A regular expression that searches each record for the word "security" is how a warehouse-robotics scheduling vendor currently picks sign-off events out of its activity downloads. It is fragile, and every other kind of record still has to be fetched first.

The Activity Feed of the Compliance API on Claude Platform can do the filtering on the server. Security posture events, which report changes to an attestation (a person's recorded statement about a security control), have the type `org_security_control_attestation_updated`. Sending it in `activity_types[]` returns only these activities:

```bash
curl --fail-with-body -sS -G \
  "https://api.anthropic.com/v1/compliance/activities" \
  -H "x-api-key: $ANTHROPIC_COMPLIANCE_ACCESS_KEY" \
  -H "anthropic-version: 2026-10-21" \
  --data-urlencode "activity_types[]=org_security_control_attestation_updated"
```

The request uses a Compliance Access Key that covers the organization and has the `read:compliance_activities` or `read:org_audit` scope.